A fractional CFO opens the reconciliation dashboard in a narrow laptop window beside a spreadsheet and cannot see the buttons at the end of each row. The page comes from the tres-recon-gaps skill of the TRES Finance plugin for Claude Code, and its tables have a minimum width of 900px. On a narrower viewport the table scrolls horizontally, so he scrolls right to reach them.

Each asset group's table has 8 columns in this order: Wallet, Platform, Fiat gap (USD), Token gap, On-chain bal., Calculated bal., Pending txs and Actions. Actions, the last column, holds the two copy-prompt buttons side by side, which is why they were the first thing to fall out of view.